**ngrok plugin: failed requests and customer networks**

According to its Claude marketplace listing, the ngrok plugin lets a user ask Claude to "see exactly which request failed and why." The listing also offers a second kind of request, connecting to devices or APIs that sit in customer networks. The first is a debugging task that pins down a specific failed request and its cause; the second is a connectivity task that reaches into a customer's network.